For a clean and contemporary look built on a grayscale palette, Anthropic's theme-factory skill offers the theme named Modern Minimalist. The theme file calls the palette sophisticated and gives maximum versatility as its purpose. Anyone browsing the anthropics/skills GitHub repository, where Anthropic keeps its implementation of skills for Claude, can find the theme at `skills/theme-factory/themes/modern-minimalist.md`.